**One label, two later uses**

Calling a Model Context Protocol (MCP) server `github` when declaring it in Claude Managed Agents (beta) affects two other places. MCP tool events in the session event stream surface that label. The matching `mcp_toolset` in the `tools` array also has to repeat it in `mcp_server_name` (Go `MCPServerName`, C# `McpServerName`, Java and PHP `mcpServerName`). The label is set by the `name` field of the server's `mcp_servers` entry.